**`history:` actions in Claude Code**

Three keybinding actions in Claude Code navigate command history. `history:search` opens history search and is bound to Ctrl+R by default. `history:previous` moves to the previous history item with the Up key, and `history:next` moves to the next item with the Down key. These are the names to use when mapping keystrokes in `~/.claude/keybindings.json`.